The `url`, `transport`, and `command` fields don't belong in the managed configuration entry for the local Microsoft 365 connector in Claude Desktop on 3P. That connector is a Microsoft 365 server that is part of the app and runs as a local process. If any one of the three fields is mixed into its entry, the app rejects the entry during configuration parsing, and the connector is missing from settings. A line in `main.log` names the dropped entry.